**Q: Our legal team asked me to track down the data processing agreement for our Claude API account. Is it a separate contract that we have to request from Anthropic?**

The document your legal team wants is Anthropic's Data Processing Addendum, or DPA. It is automatically incorporated into Anthropic's Commercial Terms of Service, so for commercial products such as the Claude API and Claude for Work it already forms part of those terms. The DPA includes Standard Contractual Clauses, abbreviated SCCs, and they come into the Commercial Terms along with it.

One exception is worth passing on to your lawyers. If any of your teams reach Claude through a third-party platform or service provider, that use is governed by the third-party platform's terms of service.